After changing only the model name in his contract-review script, a legal-tech engineer named Olu sees his requests fail with a 400 error. The script came from his Claude Sonnet 4.6 setup, where he set by hand how many tokens the model could spend on thinking.

That hand-set allowance is the cause. Manual extended thinking with `budget_tokens` is removed in Claude Sonnet 5, and using it returns a 400 error. The request is rejected; the setting is not quietly ignored. To fix the script, Olu searches it for this parameter and takes out the manual extended thinking setup:

```
budget_tokens
```

Sonnet 5 still has thinking, because adaptive thinking is on by default in that model. Anthropic lists the removal among its notes for anyone migrating from Sonnet 4.6.